**Impersonation risk and manual renewal in an MCP tunnel**

Two things together let someone pose as the proxy of your Claude Enterprise MCP tunnel: a connect token, and a certificate for the tunnel domain issued by your certificate authority (CA). Use a CA that serves nothing except the tunnel. This warning belongs to the setup where you issue the proxy's certificate yourself, the option called "Your own server certificate". On that path, nothing in the Docker Compose stack renews the certificate, since no renewal job or setup component runs. Plan to do the renewal ahead of the expiry date.